The board of a retail company has asked its newly appointed security chief to guarantee that AI agents introduce no risk at all, and he needs a way to reframe that request. Jason Clinton, Deputy CISO (chief information security officer) at Anthropic, addresses the point in "The enterprise guide to securing coding agents," dated November 23, 2026. In his words: "A CISO's responsibility in the age of agentic AI is not to achieve zero risk. Instead, our jobs are to make agentic risk legible and bounded." Clinton's reasoning is that security leaders can then deliberately accept what they can manage, "so the business moves on our terms instead of around us." For the board meeting, that changes the promise on offer from eliminating risk to making it visible, limiting it, and choosing on purpose what to accept.